**`maxResultSizeChars` version support**

`maxResultSizeChars`, which sets how many characters of a tool's text result Claude Code keeps inline rather than saving to a file, exists as a typed field on `ToolAnnotations` only in Python Agent SDK 0.2.140 or later. Older installs are not all shut out: on versions 0.1.55 through 0.2.139, `maxResultSizeChars` can still be passed to `ToolAnnotations` as a keyword argument.

```python
from claude_agent_sdk import ToolAnnotations

# typed field on 0.2.140+, keyword argument on 0.1.55 through 0.2.139
ToolAnnotations(maxResultSizeChars=100000)
```